Development history, adverse events and regulatory milestones are among the contents of the detailed drug profiles that Claude can reach through one marketplace connector. A user who wants to see how a drug was developed or which regulatory milestones it has passed can get these profiles through AdisInsight, which is powered by Springer Nature and listed in the Claude marketplace on claude.com.